**Q: I generally avoid SDK wrappers and build requests myself. What would the message thread helper actually do for me?**

It handles the bookkeeping that message threads (a Messages API beta) require, which is why it is the preferred route over setting `thread` by hand. The helper attaches the `message-threads-2026-08-12` beta header, creates the thread on the first turn, drops `system` and `tools` from continue requests, and holds the full conversation so that it can be replayed. In Python and TypeScript you get one from `client.beta.messages.thread(...)`.

Its limit is persistence: the conversation lives in memory only. If your process restarts or exits and the chat has to survive, your application needs to store its own copy of the messages.